**I pasted a link after `managed-agents-onboard` and got no interview**

*I expected the usual "describe the agent you want" prompt, with my link used as extra background. That prompt never came. Bug?*

That is the intended behavior. When a URL follows the subcommand, the page at that address takes the place of the Claude Managed Agents onboarding interview:

```
/claude-api managed-agents-onboard https://...
```

The link is therefore a substitute for the interview, not a supplement to it. To get the interview, which goes from describing your task to the agent, the environment and a live test session, run `/claude-api managed-agents-onboard` with nothing after it.